A large change to an interactive page that Claude built, known as an artifact, may turn out worse than the earlier version. Making a copy beforehand leaves a way to go back and gives the person two versions to compare. To make that copy ahead of the change, open the artifact's title menu and choose Duplicate.